Oyelaran, a platform engineer, has been asked to write the AWS config file that will be pushed to every developer laptop for Claude, and he is unsure what belongs in it. For Claude Desktop on 3P with Amazon Bedrock, a named profile that uses IAM Identity Center consists of two blocks:

```ini
[profile claude-desktop]
sso_session = corp
sso_account_id = 123456789012
sso_role_name = ClaudeDesktopAccess
region = us-west-2

[sso-session corp]
sso_start_url = https://d-xxxxxxxxxx.awsapps.com/start
sso_region = us-east-1
sso_registration_scopes = sso:account:access
```

The profile block holds the 12-digit account ID, the role name and a region, and its `sso_session` value names the session block. The session block holds the AWS access portal URL, the Identity Center region and the registration scope. The two regions differ here because Identity Center's region may differ from the Amazon Bedrock region. He substitutes his organization's values and sets `inferenceBedrockProfile` to `claude-desktop`.